A Claude Enterprise organization can ask two questions about its Security posture through the Compliance API, with both answers in beta. To see how attestations changed on the **Security posture** page in claude.ai **Organization settings**, it reads the Activity Feed, which records those changes. To see where the organization stands now, it calls the endpoint that returns the current results, placing its organization ID in the path:

```
GET /v1/compliance/organizations/{organization_id}/security_posture
```